The beta namespace of the Claude API's Go SDK is where advisor tool calls are made, since that tool is in beta. The call is `client.Beta.Messages.New` with `anthropic.BetaMessageNewParams`, `Tools` is a slice of `anthropic.BetaToolUnionParam`, and `Betas` holds the advisor constant.

```go
response, err := client.Beta.Messages.New(ctx, anthropic.BetaMessageNewParams{
    Model:     "claude-sonnet-5-6",
    MaxTokens: 4096,
    Tools: []anthropic.BetaToolUnionParam{
        {OfAdvisorTool20260301: &anthropic.BetaAdvisorTool20260301Param{Model: "claude-opus-5-6"}},
    },
    Messages: []anthropic.BetaMessageParam{ /* ... */ },
    Betas:    []anthropic.AnthropicBeta{anthropic.AnthropicBetaAdvisorTool2026_03_01},
})
```

The advisor model must be >= the top-level model, or the request returns 400.